Each round of a computer use task adds up to two entries to the conversation history: Claude's reply as an `assistant` message, then all tool results together in a single `user` message. When there are no results, the history is returned as finished. In the Python SDK, with `TOOLS` holding the `computer_toolset_20260801` entry and `process_tool_calls` as the application's helper that runs actions in order, the rounds look like this:

```python
for _ in range(max_iterations):
    response = client.messages.create(
        model=model, max_tokens=4096, messages=messages, tools=TOOLS
    )
    messages.append({"role": "assistant", "content": response.content})
    tool_results = process_tool_calls(response)
    if not tool_results:
        return messages
    messages.append({"role": "user", "content": tool_results})
```

This is the body of `sampling_loop(model, messages, max_iterations=10)`.